**An afternoon of activity is absent from `user_usage_report`**

*A colleague used Claude heavily an hour or two ago, yet `user_usage_report` in the Claude Enterprise Analytics API doesn't reflect it. Is that usage gone for good?*

It probably hasn't been attributed yet. Some usage and cost from the most recent hours has neither a product nor a user attached. In a cost or usage report grouped by `product`, it can sit in the rows with `product: null`, which hold anything not attributed to a known product. Because that recent activity has no user, `user_usage_report` and `user_cost_report` both omit it. A later data refresh assigns the product, plus the user where one exists. Request those days again afterward, and replace your stored rows instead of merging them.